**Server logs are suddenly flooded with `environment key is within 30 days of expiry`. Is something broken, and why so many copies? This is self-hosted Claude Managed Agents on Kubernetes.**

The line is a warning about an upcoming expiry. The environment key used by that request has entered the last 30 days of its 365-day validity. The volume is expected, because the server logs the warning on every request that uses such a key, and not just once. Renew the key before it expires. If the Helm charts created it, run the server chart's `helm upgrade` and then restart the dispatcher. If you created it yourself for your own workers, replace it with the `cma-server-admin` CLI from the top of the release archive.